Everything in Kofi's Rust weather helper is written except the entry point. He wants Claude for Desktop to launch the program and talk to it, and he is about to hand-write a loop that reads messages from standard input.

The `rmcp` crate already runs a Model Context Protocol (MCP) server over the stdio transport, which exchanges messages on standard input and output. The MCP Rust weather server tutorial (revision 2026-07-28) uses this main function:

```rust
#[tokio::main]
async fn main() -> Result<()> {
    let service = Weather::new().serve(stdio()).await?;
    service.waiting().await?;
    Ok(())
}
```

`Weather` is the server struct that implements `ServerHandler`. The function constructs it, serves it over `stdio()`, and then awaits `service.waiting()`. One caution applies to any stdio-based MCP server: its own code must never write to stdout, because that corrupts the JSON-RPC messages and breaks the server. Kofi sends his log lines to stderr.